**Handoff memo: taking over the overnight data-cleanup agent (Claude Fable 5.2, `medium` effort)**

Welcome to the rotation. The agent runs long, multistep jobs while nobody watches, and most tickets concern turns that end too soon.

Expect some of that at our setting. Claude Fable 5.2 is likelier to quit with work outstanding at `low` and `medium` effort. You will recognize three endings: a list of remaining steps, an offer to continue, and a stop at an ordinary obstacle such as a timeout.

Our system prompt carries Anthropic's suggested "Finishing work" text, which begins:

```text
# Finishing work
Please avoid stopping while you still owe work the user asked for. Be persistent and do not stop unless needed.
```

It goes on to call stopping early "very rarely merited", with two examples: the task can't advance without user input, or a blocker is deliberate and should not be worked past. Anthropic offers the text as a starting point, so adapt it to our jobs, and ship edits in new conversations only.

Know its limits. When Anthropic replayed recorded sessions from an agentic coding product at `medium`, a version of the text cut sessions ending with continuable unfinished work by about half and raised output tokens by about 30 percent. Most permission-seeking endings disappeared, but list-and-stop endings did not. The model also asks less often, so leave our own confirmation step for risky or irreversible actions in place.

When you approve something in the morning, spell out the action, as in "Yes, run the migration on the staging database", instead of "continue" or a thumbs-up. Keep written approval rules specific too. In Anthropic's simulated tasks with no approver, gating "sending messages to people outside this conversation" made Claude Fable 5.2 withhold about half of its routine requests to colleagues and other teams.